"Where do I type the number of reasoning tokens?" asks a developer who is configuring a wedding-seating agent on Claude Managed Agents. She wants the agent to deliberate longer over family feuds and table sizes, and she can't find a field for it.

No such field exists there. The number she has in mind is `budget_tokens`, the budget for extended thinking (`thinking.type: "enabled"`), and only the Messages API lets a developer set it. Extended thinking with your own budget is not available in Managed Agents.

The control to use instead is effort, the setting that adjusts depth and cost, which she sets on the agent's model. Managed Agents chooses the thinking mode itself. On Claude 4.5 models it turns on manual thinking with a fixed budget that she can't change, and on newer models it uses adaptive thinking.